**`page` and `next_page` in List Memories (Amazon Bedrock)**

`page` is the optional string query parameter used to paginate List Memories in the Claude API beta on Amazon Bedrock. Omit it to get the first page. For each later page, set it to the `next_page` value from the previous response. `next_page` is `null` when there are no more results.

```
GET /anthropic/v1/memory_stores/{memory_store_id}/memories?page={next_page}
```